Andre's shell alias runs `claude --effort ultracode`. After he switches to Sonnet 4.6 for a client project, the session still opens, but Claude no longer orchestrates multi-part jobs.

Ultracode, the Claude Code setting under which Claude orchestrates dynamic workflows for substantive tasks, is unavailable when workflows are turned off or when the model doesn't support `xhigh` effort. In either case, `--effort ultracode` starts the session with ultracode off, at the highest effort level the model and any cap allow, up to `xhigh`.

Sonnet 4.6 supports `low`, `medium`, `high` and `max` but not `xhigh`, so Andre's uncapped session starts at `high` with ultracode off. To get ultracode back, he needs workflows turned on and a model with `xhigh`, such as Sonnet 5 or later or Opus 4.7 or later.